Keeping an AI agent inside the data and tools its user is cleared for takes governance controls, and permission-aware retrieval, role-based access and audit logs are the three that Dust applies. They sit alongside the rest of the infrastructure Dust builds around models such as Claude: a no-code agent builder, a sub-agent delegation framework, retrieval across more than 100 data sources and an LLM picker. At the time of Anthropic's case study, Dust also had an automatic router listed as arriving soon.